**Q: How can I look up which buckets our organization has already registered with Anthropic?**

Send this Admin API request:

```
GET /v1/organizations/external_storage
```

It finds your organization's External Storage records. Each one is Anthropic's record of a bucket registered for customer-owned storage in Enterprise Frontier Safeguards (beta).

The lookup matters most when a registration fails with `storage_already_registered` in `error.details.error_code`. That code means your organization registered the same bucket earlier. Find that bucket's record with the request above, take its `id`, and carry on with the remaining setup steps using that value.